**I keep my team's hard rules in `MEMORY.md` because Claude Code treats that file as instructions to follow exactly. Still true?**

Not since Claude Code 2.1.348. That release changed auto memory so that `MEMORY.md` is no longer presented to Claude as instructions it must follow exactly. Claude Code's changelog names the replacement directly: "put strict rules in `CLAUDE.md`". If you have a rule in `MEMORY.md` that you want treated as strict, move it into `CLAUDE.md`. From 2.1.348 on, the two files differ in this respect, and `CLAUDE.md` is the one the changelog recommends for strict rules.